**I assumed any cloud that runs Claude with images would also let me use images in Managed Agents. Am I wrong about that?**

That assumption isn't backed everywhere. Three platforms list vision (image input) for the Messages API only and show no Claude Managed Agents entry:

- Amazon Bedrock (bedrock-runtime)
- Claude Models on Google Cloud (Google managed)
- Microsoft Foundry

On these, plan image features around Messages API calls, which support all Claude models. The first two accept base64-encoded images only, while Microsoft Foundry's entry has no such note.

For images in Managed Agents, the platforms listed as available are the Claude API, Claude Platform on AWS, Claude Models on Google Cloud (Anthropic managed), and Amazon Bedrock, where sources must be base64.